A product manager at a real-estate listing writer assumes she can save the new brand name now and that customers will see it only after Anthropic signs off. The order is actually the reverse. Her product has a live Linked billing app, the Claude Platform OAuth (beta) app customers link so that their organizations pay for Claude requests, and a change to a live app applies the moment the Claude Console saves it. Customers therefore see the new name while the review is still running.

She should save the change only when the name is ready to be public. In the meantime the app's status shows **In review**, unless her organization has invoiced billing, where changes start no review. When Anthropic finishes, it usually emails the outcome to the person who saved the change.